**Finding specific items in an organization's plugin list**

To see one person's plugins and skills in a Claude Team or Enterprise organization's inventory in Organization settings, choose Add filter, then Author. Showing only skills or only plugins takes Add filter, then Type, which the Inventory tab offers. Items from Anthropic, from members or from the organization's marketplaces are isolated with Source, and items grouped by who can use them with Audience. A known item is found with Search by name. Newest, Name A–Z and Most users are the orderings under Sort.